**How does the `k12-lesson-differentiation` skill decide whether my class uses OpenSciEd? My handout has curriculum branding on it.**

Saying so yourself settles it. The skill's science reference, in anthropics/k12-teacher-skills, treats OpenSciEd (OSE) use as confirmed in either of two ways. One is an explicit statement from the teacher, such as "OpenSciEd," "OSE," or "we use OpenSciEd." The other is OSE structural markers in the uploaded lesson: Driving Question Board (DQB) references, Scientists Circle or consensus model activities, or "What are we figuring out?" framing in the objective.

The teacher's explicit statement wins over signals from the provided lesson. If you say "I use OpenSciEd" and the lesson carries any curriculum branding, Claude is told to treat it as OSE-confirmed.